An IT technician copies a sign-in token into a config file for a meeting kiosk app and suspects the paste cut off part of it. He wants the program to catch a broken token before sending it to Zoom. The Windows Meeting SDK authentication guide in the Zoom plugin for Claude (anthropics/knowledge-work-plugins) offers `ValidateJWT` for this. A JWT, or JSON Web Token, is made of three parts separated by dots. The function rejects a token that is shorter than 100 characters, one that does not begin with `eyJ`, and one whose dot count is anything other than two.

```cpp
bool ValidateJWT(const std::wstring& jwt_token) {
    if (jwt_token.length() < 100) return false;
    if (jwt_token.substr(0, 3) != L"eyJ") return false;
    int dotCount = 0;
    for (wchar_t c : jwt_token) {
        if (c == L'.') dotCount++;
    }
    if (dotCount != 2) return false;
    return true;
}
```

The full version also prints the reason for each rejection to `std::cerr`.